Send to Claude is a checkbox on comments in a Claude artifact, used to ask Claude to change one part of the work. The user clicks Comment, clicks the spot to be changed, writes the request and keeps Send to Claude checked. Docs follow a different routine: there the user selects the text, adds a comment and mentions @Claude in it.